**Grouping Claude models by line**

An application that wants to group related models, such as putting Claude Opus 4.5 and Claude Opus 4.6 together under `opus`, should not guess the grouping from model IDs. The Claude API's beta `GET /v1/models` response supplies it directly as `haiku`, `sonnet`, `opus`, `fable` or `mythos`, or as `null` for a model outside any line. Since new lines may appear later, code should tolerate unfamiliar values in this field, which is called `line`.